Tomasz founded a small company and handles privacy himself, though he can call an outside attorney when he needs one. While setting up a privacy tool, he is unsure how to describe himself, since he is neither a lawyer nor entirely alone.

The `cold-start-interview` skill of the privacy-legal plugin, in Anthropic's claude-for-legal GitHub repository, asks who will use the plugin day to day and offers three options:

1. **Lawyer or legal professional:** an attorney, paralegal, or privacy ops working under attorney oversight.
2. **Non-lawyer with attorney access:** a non-lawyer in a DPO (data protection officer) office, a privacy program manager, or a founder handling privacy with an in-house or outside attorney to consult.
3. **Non-lawyer without regular attorney access:** someone handling the work themselves.

Option 2 describes Tomasz. The answer matters because it feeds every skill's work-product header and output framing.